A deleted row coming back in Claude Code's agent view (research preview) was a bug in versions before v2.1.206. The session stayed in the list held by the supervisor, the process that manages background sessions, so it resurfaced when the supervisor restarted. The fix made deletion remove that entry too, whether the session was deleted with the `Ctrl+X` shortcut or with `claude rm`.